**Troubleshooting: TypeScript SDK debug logs are missing or incomplete**

These entries apply to the Anthropic TypeScript SDK, `@anthropic-ai/sdk`.

*Symptom: `logLevel: "debug"` is set and pino is the logger, yet no debug lines show up.* The client option controls only what the SDK forwards. Pino then applies a threshold of its own, and its default of "info" suppresses debug messages. Raise pino's verbosity to match:

```typescript
import pino from "pino";

const logger = pino({ level: "debug" });
const client = new Anthropic({
  logger: logger.child({ name: "Anthropic" }),
  logLevel: "debug"
});
```

The reverse mistake has the same effect. A logger at "debug" receives no debug messages if the client's `logLevel` is left at its default of `'warn'`, because `logLevel` keeps filtering when a custom logger is attached.

*Symptom: debug lines appear through pino, but without headers or bodies.* This comes from the logger. Pino belongs to the group of loggers that emit just the message text. To inspect headers and bodies, remove the `logger` option so that the SDK uses its default logger, `globalThis.console`.

*Symptom: the default logger shows `messages` as `[Array]`.* Node.js and Bun abbreviate nested values in this output. Headers and bodies are printed, but nested content is shortened.

*Symptom: the observability platform shows no spans for Claude API requests.* Spans come from OpenTelemetry tracing, not from the logger. The SDK produces one span per request that it sends when the application has registered an OpenTelemetry tracer provider, so confirm that a provider is registered and that its spans are being sent to the platform.